After moving its research assistant from direct Messages API calls to Managed Agents, a market-analysis firm wants to keep one behavior: when a model declined a request, the SDK used to try a backup model on its own. The developer looks for a way to attach the same setting to the agent.

That behavior was client-side fallback, SDK middleware that retries a refused request on the next Claude model in a list. It is in beta on select models, and the Messages API is the only API that it works through, via the SDK's beta Messages methods. Managed Agents doesn't have it.

For the agent, the developer handles the refused turn as Anthropic's refusals and fallback guidance describes. Any parts of the product that still call the Messages API through the Python, TypeScript, C#, Go, Java, PHP, or Ruby SDK can keep the middleware on a supported model.